Reaching Claude Platform on AWS from Go got a dedicated AWS client on 2026-05-11, in `anthropic-sdk-go` 1.42.0. For Amazon Bedrock, the Mantle client that had been introduced in 1.32.0 started using the auth header on 2026-04-14, in release 1.36.0. Vertex users who wanted the EU region received it on 2026-04-10 with version 1.35.0 of the Anthropic Go SDK.